A volunteer-run genealogy site uses the Claude API to summarize old parish records, on a donation budget that is running thin. So far Bea, its only developer, has saved money by trimming words from prompts and guessing at the effect.

The Claude Platform Cost Optimization page replaces the guessing with measurements. It is at `https://platform.claude.com/docs/en/about-claude/models/optimizing-for-cost-and-intelligence.md` and presents:

- measured cost levers, meaning the changes that lower spend
- savings from caching and from batches
- cost-per-task comparisons across effort levels and across models
- budget controls
- guidance on using multiple models

For Bea, the cost-per-task comparisons inform her choice of model and effort level, and the cache and batch material shows what those options save. Budget controls speak to the fixed donation pot. Because the URL ends in `.md`, `curl` or a web fetch tool returns it as Markdown.